`credential_types` is an optional array on the `mcp_directory_server_updated` activity, which the Claude Compliance API returns from `GET /v1/compliance/activities` when an organization changes its MCP directory listing. For a credential action, the array lists the kinds of credential that changed, using the values `client_id`, `client_secret`, `header` and `unspecified`. Only the kinds are given: credential values, client IDs and header names aren't recorded.